# Decision guide: you learned something in Claude Code, so where does it go?

This guide is for a champion, the engineer who helps a team adopt Claude Code by sharing what works. Anthropic's Claude Code champion kit sets the governing principle: put examples in places that the team already reads during normal work instead of creating a new destination.

**Is it a fresh discovery or a prompt that worked?** Post it in `#claude-code` or a general engineering channel as a screenshot with a sentence or two of context.

**Is it tied to code under review?** Add a single line to the pull-request description, where reviewers see the approach applied to real code.

**Is the audience your lead or a skip-level manager?** Use the standup or weekly written update, and give one sentence about one concrete outcome. The purpose there is to make usage normal.

**Will it stay useful for a long time?** Write a short page in the team wiki and link it from the channel topic. Durable patterns, custom skills and `CLAUDE.md` examples belong there. A `CLAUDE.md` example is the fix for the complaint that Claude Code does not understand the codebase's conventions: `/init` generates the file, and the team then adds its conventions, its test commands and any directories to avoid.

**Did a colleague ask you directly?** Reply with the actual prompt that you used rather than an explanation of it. If a specific feature would unblock them, name it. "Try plan mode—press Shift+Tab until you see it" helps more at that moment than a documentation link does.